**Troubleshooting: a `400` when sending a user profile ID to Claude in Microsoft Foundry**

**Symptom.** You created a user profile, the record that attributes requests to one end customer, in your Claude API organization. A request to your Claude in Microsoft Foundry deployment carries its ID in the `anthropic-user-profile-id` header and comes back with a `400`.

**Check the hosting first.** The steps below apply to deployments hosted on Anthropic. For a deployment hosted on Azure, get in touch with your Anthropic account team before you send any user profile IDs.

**Cause to look for.** On an Anthropic-hosted deployment, the header is the correct place for the ID, but only after the organization that holds your Foundry resource has been linked. Until the link is in place, a request bearing the ID of a profile from your Claude API organization returns a `400`.

**Fix.** Send your Anthropic account team two values:

1. The Azure tenant ID of your Foundry resource.
2. The ID of the organization that creates your user profiles.

Wait until the team confirms the link, then resume sending the header.

**A workaround that is not available.** Recreating the profile on Foundry does not avoid the link, because Microsoft Foundry doesn't offer the `/v1/user_profiles` endpoints. An organization on the Claude API is where profiles for these deployments are created.